Hana's booking tool asks travelers for a seat preference midway through a call, and it crashes whenever someone closes the dialog. Her code reads the answer as if one always arrives.

The tool runs on a Model Context Protocol (MCP) server and uses elicitation, the feature through which a server requests information from the user via the client. MCP version 2026-07-28 says servers SHOULD NOT assume that elicitation requests will always succeed. They MUST handle three cases: the user declines, the user cancels, or the client fails to process the request.

The response's `action` field is `accept`, `decline` or `cancel`. A closed dialog produces a cancel, which typically omits `content`:

```json
{
  "action": "cancel"
}
```

Hana can prompt again later after a cancel and offer alternatives after a decline. She also adds handling for a client that fails to process the request.